`agents/setup.sh` is the provisioning script of the Sentry triage quickstart for Claude Managed Agents in anthropics/claude-quickstarts. It records the Sentry organization and project slugs, runs `ant apply`, creates the OAuth credential if the vault has none, and syncs the deployment on re-runs. The resources that `ant apply` reads are three files: `agents/sentry-triage.md` for the agent, `environments/sentry-triage.yaml` for the environment and `vaults/sentry-triage.yaml` for the vault.

```bash
./agents/setup.sh --org <org-slug> --project <project-slug>
```